An AWS-centered team might ask whether it can run Claude agents under IAM access control and still define them as code. In early December 2026 both parts arrived in beta. The as-code part was the Terraform provider of December 3, 2026, which covered many of its resources on Claude Models on Google Cloud (Anthropic managed) and Claude Platform on AWS, and memories, memory stores, and agents on Bedrock. The AWS-operated, AWS-billed service with access under AWS IAM, launched December 1, 2026, is Claude Managed Agents on Amazon Bedrock.